A finance lead, Ruth, notices that her team's invoice assistant now sends requests of under a kilobyte where it used to send megabytes. She pencils in a large drop in the Claude API bill and asks the developers to confirm it.

They should correct the forecast. The smaller requests come from message threads, a Claude API beta (`message-threads-2026-08-12`) that keeps the conversation on the server. Threads save upload time, not tokens. Claude still reads the full conversation on every call, and in the Claude Cookbook's latency test on Haiku 5.5, published November 2, 2026, the cost was the same with and without threads.

What Ruth's users gain is a shorter wait before the answer begins. For spending, prompt caching is the lever to look at. Threads don't cache the prompt, so `cache_control` has to stay on every request.